**Why `create` returns before the batch has answers**

*New to Claude's Message Batches API. I called `client.messages.batches.create(...)` in Python and my next line ran right away with no answers. How do I hold off until they exist?*

Batches are processed asynchronously, so the create response shows `processing_status` as `in_progress`. Take the batch's `id` from that response and poll: retrieve the batch, leave the loop when the status equals `"ended"`, and sleep between checks otherwise.

```python
import time
import anthropic

client = anthropic.Anthropic()

MESSAGE_BATCH_ID = "msgbatch_01HkcTjaV5uDC8jWR4ZsDV8d"

while True:
    message_batch = client.messages.batches.retrieve(MESSAGE_BATCH_ID)
    if message_batch.processing_status == "ended":
        break
    time.sleep(60)
print(message_batch)
```

This loop checks every 60 seconds. Most batches finish in less than 1 hour, and results are ready once the loop exits.